If a marketing draft from Claude Cowork misses the structure or voice you had in mind, give Claude something to match by placing an example you like in the folder it reads from. If you would prefer a choice of approaches, request several and select the strongest. The wording for that second technique, appended to your prompt, is "draft three versions with different angles."